**Glossary: the bookkeeping terms of a Claude app eval runner**

An eval runner feeds test inputs to an application built on the Claude API, grades the outputs and stores the results. These terms describe how it keeps its records.

**`(case, rep)` key.** The pair that identifies one input case and one repetition of it. Each row in `results.jsonl` occupies one such slot.

**Incremental write.** Saving a result row to disk the moment its case completes. A runner that holds everything for one batch at the end loses its finished cases in a crash.

**Idempotent resume.** Restart behavior keyed on `(case, rep)`. The runner skips exactly the slots already written, so it never produces a duplicate-rep row whose score and transcript came from different calls.

**Failure class.** A label recorded on every failed attempt, with four possible values: refusal, harness-or-serving error, timeout, or genuine failure. The label exists because zeros with different causes look identical in the score column and need different handling.

**Graded outcome.** A result that the grader could score, a refusal being one example. Its failure class is stored in `grade` or in the row's `meta`.

**Errors sidecar.** A separate file, `errors.jsonl`, that can hold harness failures. Such a failure must stay out of the `(case, rep)` slot in `results.jsonl`. Resume treats a filled slot as done and would never run that case again.

**Append-only.** The sidecar's rule across resumes. A `(case, rep)` that fails three times appears three times, once per failed attempt.

**Superseded.** The status of error rows once the same `(case, rep)` succeeds in `results.jsonl`. The success takes precedence over the earlier error rows.